An inventory spreadsheet at an elevator-maintenance firm needs a row for every AWS role, and the developer filling it in wants to predict what Anthropic's roles will be called for the firm's Claude dispatch tool.

For customer-owned storage on Amazon S3, part of Enterprise Frontier Safeguards (EFS, in beta), the names have one shape:

```
anthropic-efs-<RoleDigest>-<ending>
```

`RoleDigest` has 20 characters and is specific to this one setup. The ending names the job, and each role allows just one kind of work. The spreadsheet therefore gets seven rows, ending in `ingest`, `read`, `maintenance`, `media-erasure`, `verify`, `transcripts` and `review`.

A setup that already passed **Test setup** may have fixed names such as `anthropic-efs-ingest`. Leave such a setup alone: applying a seven-role file in its Terraform folder deletes the fixed-name roles and cuts off Anthropic's access.